**Once my Claude Managed Agents agent hands work to other agents, is it a black box until the final answer lands? I'd like to see what they're doing.**

You can watch both kinds of multiagent work. Each agent on the roster (`subagents.predefined_agents`) works in its own session thread, a context-isolated event stream with its own conversation history, and you can list those threads and stream them. A workflow run, the server's background execution of a program that runs many agents in phases, is followed by its phases, and every one of the run's threads can be read as well.

If a summary looks wrong, open the thread of the agent that handled that piece and read what it did. Managed Agents is in beta, and the SDK adds the `managed-agents-2026-04-01` header on `client.beta.agents.*` and `client.beta.sessions.*` calls.